**Architecture decision record: built-in or custom tool search**

*Context.* Our service gives Claude a catalog too large to load in full, so tool definitions must be loaded on demand, meaning only when Claude needs them. Claude Platform supports two approaches.

*Option A: the tool search tool.* This is a server-side tool that Anthropic runs. It comes in two variants, both available on Claude 4.5 and later models:

- `tool_search_tool_regex_20251119`, for which Claude constructs regex patterns
- `tool_search_tool_bm25_20251119`, for which Claude writes natural language queries

For each call, the tool definitions in the request are searched in memory, and nothing is stored after the response. The feature is eligible for zero data retention (ZDR), although restrictions apply to Covered Models.

Its status is stable on the Claude API, Amazon Bedrock, Claude Platform on AWS, Microsoft Foundry, and Claude Models on Google Cloud in both the Anthropic managed and Google managed forms. One exception affects Amazon Bedrock's bedrock-runtime: there the tool is reachable through the InvokeModel API and not through the Converse API.

*Option B: a custom tool search.* A developer can implement tool search on the client side instead. The search logic is then ours to write and to run in our own application.

*Decision.* We take Option A with the BM25 variant on `claude-sonnet-5-6`. Nothing in our catalog calls for search logic of our own, and the API already performs the search.

*Consequences.* Any deployment on bedrock-runtime must call InvokeModel. If we later want to control the search ourselves, Option B remains open.